Helena, a DevOps contractor, has restricted network access for a client's workspace. The client's developers now ask her to make three extra libraries available in it, and she wants to know whether her network setting affects that request.

It does. In the beta Environments API of the Claude platform, packages are specified through the `BetaPackagesParams` object. When the environment uses `limited` networking, specifying packages that way requires one more setting:

```
networking.allow_package_managers = true
```

The line above is shorthand for the field and the value it must hold. Helena can keep `limited` networking and still list the three libraries in `BetaPackagesParams`, provided that `networking.allow_package_managers` is `true`. The requirement is stated specifically for `limited` networking.